A product designer is sketching an in-app helper for a budgeting service and wants to know how such a helper can grow from answering questions to getting things done. The path bunq took, as told in Anthropic's customer story about the neobank, is one model. In 2023 bunq launched Finn, a conversational assistant that helps users search their finances and find their way around the app. bunq's plans went beyond that basic help, and it built a multi-agent system, an arrangement of several AI agents working together, that can securely act on a user's behalf if the user asks it to. Acting on request, the system investigates issues, processes documents and executes complex banking operations. The condition matters for the designer: bunq's system acts for users when they ask.